**Q: Why do business owners give up on the social-content-engine skill?**

According to the skill's gotchas file in Anthropic's small-business plugin, the stated adoption barrier is voice fidelity, meaning how closely the captions match the way the owner actually writes. The file says owners do not abandon the skill because the graphics are wrong. They abandon it "because the caption sounds like a brand account and not like them." The shared voice profile addresses this: it exists so that a correction the owner makes once holds across every skill. The file's bad example has Claude drafting 12 captions in a general industry register and rewriting all 12 after the owner says "this doesn't sound like me."